A data team lead is writing permission rules for a repository in which analysts keep their Jupyter files under a `notebooks` folder. She wants one rule that governs Claude Code's changes to those files, and she is unsure what such a rule should be called, since notebooks are changed by their own tool.

That tool is NotebookEdit, which modifies a notebook cell by cell, and its permission rules are written in the `Edit(...)` path format. A permission rule controls which tools Claude can use and when it asks first. She writes the rule with the folder's path pattern:

```
Edit(notebooks/**)
```

This rule covers NotebookEdit calls on the files in the `notebooks` directory.